At least one visual scaffold belongs in every science lesson plan, and the plan has to explain to the teacher why that scaffold was chosen. The time allotted must be realistic for the whole lesson and for each part of it, with the instruction "do not overload the lesson." Both rules apply to all lessons under the heading "Build the lesson" in `references/science.md`, the science file of the `k12-lesson-plan-creation` skill in anthropics/k12-teacher-skills.